Fatima repaired her team's collector on Tuesday, and spans are showing up again. On Thursday the export's status still shows `timeout`, and a colleague asks whether the problem has come back.

The leftover message is normal for the `anthropic_telemetry_destination` resource of the Anthropic Terraform provider. In its read-only `delivery_health.traces` block, `last_error` describes the most recent failed delivery and `last_error_at` gives the time of that failure. The two always change together, and a later successful delivery doesn't clear them, so the presence of an error message does not show that deliveries are failing now.

To answer her colleague, Fatima compares `last_error_at` with `last_success_at`, the time of the most recent successful delivery. If `last_success_at` is later than `last_error_at`, a delivery has succeeded since that failure.